**Graph permissions for your own Entra app in Claude for Outlook**

An organization's own Entra app for Claude for Outlook needs four Microsoft Graph delegated permissions, added under API permissions:

* `Mail.ReadWrite`
* `Calendars.Read`
* `User.Read`
* `offline_access`

After adding them, select "Grant admin consent" for the tenant. On this path the administrator does not use Anthropic's admin consent link at all. Users are not shown a Microsoft permissions prompt, since the tenant has already consented to its own application.